**Timeline: how the research step of the clinical-trial-protocol skill finishes**

Anthropic's clinical-trial-protocol skill is part of the healthcare plugin in the anthropics/healthcare GitHub repository. It generates preliminary trial protocols for medical devices or drugs, and its first stage is a research step. After the regulatory research and the search for similar trials, four sub-steps remain.

1. **Sub-step 4, find published protocols.** Claude may use only the ClinicalTrials.gov MCP Server, and generic web searches are ruled out. It passes relevant NCT IDs (trial identifiers such as "NCT04267848") to the `get_trial_details` tool to retrieve protocol documents, and it extracts protocol PDFs when the MCP interface makes them available.

2. **Sub-step 5, synthesize.** Findings are condensed under five headings. Study design covers the most common design, comparators, blinding and phases. Endpoints covers primary and secondary endpoints, measurement methods and timing. Sample size gives the range by phase or study type along with powering considerations. Duration spans the treatment period, follow-up and total duration. Population records common inclusion and exclusion criteria, age ranges and disease severity.

3. **Sub-step 6, save.** The results go into a waypoint file, `waypoints/01_clinical_research_summary.json`, of about 10-15KB. The research step's other output is the existing `waypoints/intervention_metadata.json`, updated with regulatory information.

4. **Sub-step 7, report and pause.** Claude creates an artifact with a concise summary: the steps taken and key findings, the regulatory pathway determination, the clinical trial search results, and next steps for protocol development. It then stops and asks the user whether to proceed. The skill's Step 2 begins only if the user confirms.